# Worked example: JIT with group mappings on a Claude Team plan

Priya is the Owner of a Claude Team plan organization with single sign-on in place. She wants people to join at first login with a role taken from their Identity Provider (IdP) groups, so she selects Just-in-time (JIT) in User provisioning. The Enable group mappings toggle now appears there. It assigns roles or seat tiers from IdP group membership and is shown once JIT or SCIM directory sync is selected.

In the IdP she creates a group per role and a group per seat type: `anthropic-claude-owners`, `anthropic-claude-admins`, `anthropic-claude-users`, `anthropic-claude-premium` and `anthropic-claude-standard`. No naming rule forces this. A marker such as `anthropic-claude-` (or `anthropic-console-` for Console) is only recommended so the groups are easy to spot. She adds herself to the owners group, since at least one user, herself included, must be in a group mapped to Owner. In Console the equivalent role is Admin.

Back in Claude she switches the toggle on, clicks "Add" beside each role and picks the matching group from the dropdown. She checks that every employee is in one of the role groups, because a user in no role-based group gets no account. Seat groups are optional, but she fills in Assign seat tiers to IdP groups anyway, knowing that anyone left out receives the highest available seat type. Single-seat Enterprise would skip seat groups and give each user an Enterprise seat if one is available.

She saves only after all users are assigned. Marco, who is in both the admins and users groups, logs in and becomes Admin, the highest-permissioned role among his groups. When he later moves to a different seat group, the change lands at his next login. If he lost all group access, he could not log in but would stay listed until a login attempt or manual removal.